**Q: Does Anthropic's prompt engineering tutorial ever get to realistic business prompts? If so, which fields?**

Yes, in its final chapter. Chapter 9 of Anthropic's Prompt Engineering Interactive Tutorial is "Building Complex Prompts (Industry Use Cases)." It starts with building a complex prompt from scratch for a chatbot, then covers complex prompts for legal services. Two exercises follow, one on complex prompts for financial services and one on complex prompts for coding, and the chapter closes with "Congratulations & Next Steps." Chapter 9 is part of the Advanced level. The course is in the GitHub repository anthropics/prompt-eng-interactive-tutorial, which is no longer maintained and will be archived on or after December 21, 2026.